**I'm forever flipping between where I write code and GitHub just to deal with issues and PRs. Would the GitHub plugin for Claude Code let me stay put?**

Yes, that is what it is meant for. The GitHub plugin for Claude Code lets developers handle four kinds of GitHub work without leaving their development environment: repositories, issues, pull requests and workflows. It reaches GitHub through the official GitHub MCP server. If you notice a bug while coding, for example, you can ask Claude Code "Create an issue for the login bug in my-app repo" and keep working where you are.